**How do I make Claude Code's voice input understand Japanese? Do I need a language code or can I just write the name?**

Either form is accepted. The `language` setting that Claude Code voice dictation uses takes a BCP 47 language code (the standard short tag, `ja` for Japanese) or the name of the language. You can change it through `/config` or edit your settings directly. This example uses the name:

```json
{
  "language": "japanese"
}
```

With the code, the same setting looks like this:

```json
{
  "language": "ja"
}
```

This is also the setting that controls Claude's response language, so the value affects replies as well as dictation.